"The video call thing is broken" is all a colleague wrote to Marcus, who leads an agency's integrations team. He needs to know what to ask before anyone starts guessing.

The Zoom plugin in Anthropic's knowledge-work-plugins repository covers this in its reference "Forum-Derived Top Questions (Meeting SDK)", which lists five routing questions to ask first about a Zoom Meeting SDK problem:

1. Which platform is it: Web, Android/iOS, Windows/macOS or Linux headless?
2. On the web, is it Client View (CDN with `ZoomMtg`) or Component View (npm with `ZoomMtgEmbedded`)?
3. Does the user join as a participant or start as host?
4. Which auth inputs are available?
5. What is the full error code or message, and which SDK version?

The answers matter because some UI changes work in only one web view, and raw data availability varies by platform.